Generating as many as 300k output tokens on Claude Platform takes three things together. The request must go through the Message Batches API. The model must be one of nine: Claude Opus 4.6, Opus 4.7, Opus 4.8, Opus 5 or Opus 5.5, Claude Sonnet 4.6, Sonnet 5 or Sonnet 5.5, or Claude Haiku 5.5. Claude Mythos 5.2 is not among them. Finally, the request must carry this beta header value:

```text
output-300k-2026-03-24
```